**One output limit shared by thinking and the answer**

A workload that used no thinking on Claude Sonnet 4.6 gets adaptive thinking by default on Claude Sonnet 5. Thinking and the response text then draw on a single hard cap for total output, which is `max_tokens`, and that value deserves a second look during migration. Developers who previously ran with thinking off are advised to test Claude Sonnet 5 with thinking enabled and a lower effort parameter level.